**Draining** is the status of a customer-owned bucket in Enterprise Frontier Safeguards (EFS, in beta) that a workspace once used and none uses now. For an Amazon S3 bucket in that state, you end Anthropic's use of it by deleting its storage destination, and you can't reverse that delete. Not every organization is allowed to perform it. If yours isn't, leave Anthropic's access to the bucket in place and talk to your Anthropic account team first.